A contracts manager finds that the setup interview for Anthropic's commercial-legal plugin recorded the wrong person as the final escalation point. She wonders whether she has to correct it separately in each workflow she uses.

One edit is enough. The plugin, part of the claude-for-legal GitHub repository, has a cold-start-interview skill that writes a document titled "Commercial Contracts Practice Profile" to this path:

```
~/.claude/plugins/config/claude-for-legal/commercial-legal/CLAUDE.md
```

The profile's opening note invites direct editing, because every skill in the plugin reads the file before doing anything: "If something below is wrong, fix it here and it's fixed everywhere." She opens the file, changes the name wherever it appears, and saves it. From then on, each skill in the plugin reads the corrected version when it starts.